**After all the tuning, what's my safety net if Claude spending still runs away?**

A workspace spend limit. It backs up every cost lever on the Claude Platform, both the free wins (such as prompt caching) and the tradeoffs (such as effort or model choice).

If the risk comes from agent loops where a few runs are very costly, set a Claude Managed Agents session budget as well, so you have both controls in place. Watch the unit when you set it: a Managed Agents budget amount is in cents, so "500" means $5. Session budgets count as a tradeoff lever, one that exchanges cost for intelligence.